The visible reply, meaning the answer text shown to a user, barely moved in Anthropic's effort sweep on Claude Opus 5.5. It stayed at about 400–480 tokens at `low`, `medium`, `high`, `xhigh` and `max`, because the prompt set its length by asking for under 200 words. Effort, the Claude API setting for tokens spent on a response, still changed the totals, and thinking carried that difference. These observations come from three runs of a single prompt.